The head of a materials lab is preparing a paper whose figures and simulation scripts were produced with an AI assistant's help. She asks two things: who owns those results, and could they end up teaching a future model?

Her lab used Claude Science on a Team plan, so Anthropic's Commercial Terms of Service apply, as they do on Enterprise plans. Under them Anthropic "may not train models on Customer Content from Services." It may use content to improve its models only when the organization expressly chooses to allow that. On ownership, as between the parties and to the extent permitted by applicable law, the organization "retains all rights to its Inputs" and "owns its Outputs." The outputs include the analyses, code, and results that researchers produce with Claude Science, which covers her figures and scripts.